The ap-processor skill in Anthropic's small-business plugin tells Claude to ask the owner once for matching tolerances, the limits beyond which a mismatch on a vendor bill gets flagged, and to remember the answer. For an owner with no policy, it supplies four defaults. Price variance is flagged above 2% or USD 25 per line, whichever is larger. Quantity variance is flagged for any overage at all. Freight and fuel surcharges not on the purchase order (PO) are flagged above USD 50. Total variance is flagged above 1% of PO value.